Describing the key and encrypting with it are restricted differently in the sample KMS key policy for customer-managed encryption keys (CMEK) on Claude Platform on AWS. `kms:DescribeKey` has a single condition, where `<AWS_ACCOUNT_ID>` identifies the account hosting your organization:

```json
"ArnLike": {
  "aws:SourceArn": "arn:aws:aws-external-anthropic:*:<AWS_ACCOUNT_ID>:workspace/*"
}
```

Encryption and decryption need that same match plus a second one on the workspace's compartment ID, which replaces `<COMPARTMENT_UUID>` in the `StringEquals` entry:

```json
"StringEquals": {
  "kms:EncryptionContext:anthropic:compartment_uuid": ["<COMPARTMENT_UUID>"]
}
```